A developer who needs reliable knowledge through Oct 2026, 1M tokens of context and 128K tokens of max output has two models to weigh, one costing twice as much as the other. Both run adaptive thinking at all times and default to `medium` effort on the Claude API. At $4 per million input tokens and $20 per million output tokens, the model is Claude Opus 5.6. At $2 and $10, it is Claude Sonnet 5.6.